The `Type` field on the tool-search params of the Anthropic Go SDK is a string enum that you must set yourself. Other Anthropic-defined tool structs use `constant.*` types and accept an empty `{}`, but these two do not follow that rule. `ToolSearchToolRegex20251119Param` is the regex variant and `ToolSearchToolBm25_20251119Param` is the BM25 variant, and each has its own enum value.

```go
regex := anthropic.ToolSearchToolRegex20251119Param{
    Type: anthropic.ToolSearchToolRegex20251119TypeToolSearchToolRegex20251119,
}
bm25 := anthropic.ToolSearchToolBm25_20251119Param{
    Type: anthropic.ToolSearchToolBm25_20251119TypeToolSearchToolBm25_20251119,
}
```